**Q: What is the knowledge-synthesis skill, and where does it live?**

It is one of the skills in the enterprise-search plugin in Anthropic's GitHub repository anthropics/knowledge-work-plugins, at `enterprise-search/skills/knowledge-synthesis/SKILL.md`. The plugin searches a company's connected tools, such as email, chat, documents and wikis, with a single query. The knowledge-synthesis skill handles what comes back. It combines results from multiple sources into coherent, deduplicated answers with source attribution, scores confidence by freshness and authority, and summarizes large result sets. Its frontmatter marks it as not user-invocable. These are two of its frontmatter fields:

```
name: knowledge-synthesis
user-invocable: false
```